**`command` field of `sessionStatusLine`**

The `command` field of the `sessionStatusLine` key tells Claude Desktop on third-party (3P) which program prints the status line, the organization text above the message box. Its value is the program's full path, with no arguments and no shell syntax:

```json
{ "sessionStatusLine": { "command": "/opt/example/bin/status-line" } }
```

A Windows path written in JSON needs each backslash doubled:

```json
{ "sessionStatusLine": { "command": "C:\\Program Files\\Example\\status-line.ps1" } }
```